`client.messages.create`, called twice on one shared `messages` list, produces a follow-up turn with thinking in the Python SDK for the Claude Messages API. Between the calls, the list gains the entire `first.content` as the assistant turn, then the new user message. Because `first.content` includes the thinking blocks, Claude Opus 5.6 keeps its earlier reasoning.

```python
import anthropic

client = anthropic.Anthropic()

messages = [
    {
        "role": "user",
        "content": "A train covers 210 km in 2.5 hours. "
        "What is its average speed?",
    }
]

first = client.messages.create(
    model="claude-opus-5-6",
    max_tokens=16000,
    thinking={"type": "adaptive"},
    messages=messages,
)

messages.append({"role": "assistant", "content": first.content})
messages.append({"role": "user", "content": "What if the trip takes 3 hours?"})

second = client.messages.create(
    model="claude-opus-5-6",
    max_tokens=16000,
    thinking={"type": "adaptive"},
    messages=messages,
)

for block in second.content:
    if block.type == "text":
        print(block.text)
```